A backend developer at a logistics company has built an agent on the Claude API that keeps notes about carrier preferences. One morning a note looks wrong, and she has the ID of one past change from her logs. She wants to see exactly that one change, without pulling the whole history.

The Claude API's beta Retrieve a Memory Version endpoint fits. A memory version is one entry in a memory's history, and this endpoint fetches a single one by ID:

```
GET /v1/memory_stores/{memory_store_id}/memory_versions/{memory_version_id}
```

The method is GET, and the path nests the version under its memory store. The response is one `BetaManagedAgentsMemoryVersion` object, which records the change and who made it. The documented example requests send the beta header `anthropic-beta: agent-memory-2026-07-22`.